`data[]` cells in a Snowflake SQL API v2 response are always JSON strings regardless of column type, according to the snowflake-api skill in Anthropic's claude-tag-plugins repository. `fixed` and `real` values are numeric strings such as `"42"` or `"3.14"`, `binary` is a hex string, and `boolean` is `"true"` or `"false"`. `variant`, `object` and `array` values are JSON strings that can be parsed with another `jq` pass. NULL is the exception: it is `null`, or the string `"null"` with `nullable=false`.

```json
"data": [ ["1", "foo"], ["2", "bar"] ]
```